Applications that call Claude through the OpenAI-compatible endpoint at `POST /v1/chat/completions` show up in API tracing as of December 15, 2026. Prompts and responses from that traffic are delivered as well to any telemetry destination whose setting is Full content. To locate these requests among your exported OpenTelemetry spans, look for the span name `anthropic.chat.completions.create`.